**Glossary: five terms used when profiling Claude API spend**

**Thinking tokens.** These are the tokens a Claude model spends on thinking. Where a Claude API response carries the field `usage.output_tokens_details.thinking_tokens`, it meters that spend directly, so the figure need not be inferred.

**Iterations.** Some requests run a server-side step, with compaction as one example. The tokens of such a step are itemized under `usage.iterations`. A profile that reads only the top-level `usage` counts gets these requests wrong, and the correct practice is to sum the iterations.

**TTL walk.** This is a simulation that estimates the prompt-cache hit rate from request timestamps when no usage data exists. TTL (time to live) is how long a cache entry lasts. The timestamps are sorted, and a request scores a hit when its gap to the request just before it is <= the TTL. Because every cache read refreshes the entry, the clock restarts at each request and does not run from the original write.

**Savings ceiling.** A cost lever is one way of lowering spend, such as caching or batching, and its ceiling is the most it could save. The ceiling is computed from the workload's spend components, measured or estimated. Any per-model figure comes from a freshly fetched copy of Anthropic's Cost Optimization page. When that fetch fails, the ceiling is carried as a relative bucket.

**Quoting unit.** The form in which a ceiling is reported depends on the evidence. Usage and cost reports permit a dollar range labeled `measured`. App-side `usage` logs, or nothing more than a bill total reported by the user, permit a percentage of the current bill. With neither, the report uses relative buckets ("largest / medium / small") or an order-of-magnitude band and gives no specific figures.